`PUT /incidents/{id}` updates one PagerDuty incident and requires a `From:` header. The pagerduty-api skill in Anthropic's claude-tag-plugins repository describes the body as an `incident` object of type `incident_reference` that can set `status` to `acknowledged` or `resolved`, along with `urgency`, `escalation_level`, `assignments`, `priority`, `title` and `resolution`. Without an ID, `PUT /incidents` performs a bulk update from an `incidents` array. The single-incident shape, in shorthand:

```
{"incident":{"type":"incident_reference","status":"acknowledged"|"resolved","urgency","escalation_level":N,"assignments":[...],"priority":{...},"title","resolution"}}
```